A bakery owner has chosen her new counter lead and would like the paperwork to take care of itself, including getting the person set up to be paid. The hiring-screener skill in Anthropic's small-business plugin treats that shortcut as a mistake. Among the failure modes in its gotchas file is "auto-creating the payroll record", and the bad example is "Push the new hire to Gusto as part of the onboarding checklist."

The skill gives Claude three steps in order. Claude shows the exact values, confirms each one with the owner, and only then hands off. The file explains the caution by saying that pay rate, classification and start date have legal and tax consequences. For the bakery owner, this means reading and confirming every value herself before the handoff happens.